Two services at a freight-forwarding startup both reuse a long shipping-procedures text, and a reviewer is puzzled. One file is commented "automatic" and the other "manual", yet the setting reads identically in both. He assumes one of them has the wrong value.

Both files are correct. Claude API prompt caching uses the same value, `{ type: "ephemeral" }`, in either pattern, and position alone tells them apart. At the top level of the request it means automatic caching of the last cacheable block. On a specific content block it means manual caching, used for fine-grained control. In the TypeScript SDK:

```typescript
// Top level: automatic
await client.messages.create({
  model: "claude-opus-5-6",
  max_tokens: 16000,
  cache_control: { type: "ephemeral" },
  system: procedures,
  messages: [{ role: "user", content: "How are pallets labelled?" }],
});

// On a block: manual
await client.messages.create({
  model: "claude-opus-5-6",
  max_tokens: 16000,
  system: [{ type: "text", text: procedures, cache_control: { type: "ephemeral" } }],
  messages: [{ role: "user", content: "How are pallets labelled?" }],
});
```

Automatic is the recommended pattern.